When a product manager has prototyped a feature in a Claude conversation and an engineer needs to build it, the handoff has two parts. The engineer needs "Can edit" access to the Claude Design prototype. With that granted, the engineer opens Claude Code in the project's repository, pastes in the link to the design and requests an implementation. This path is for designs that weren't created in a Claude Code session.